Passing `--profile` with a name that doesn't exist makes API requests fail in the latest version of the Claude Platform `ant` CLI, unless a key or token is piped to the command. A developer unsure whether a profile (a named, stored sign-in) was called `work` or `other-ws` can check before running anything. The command that shows the CLI's profiles is `ant profile list`, typed with nothing after it.

```bash
ant profile list
```